**One stream for every agent's live text?**

*We're building a dashboard showing several agents writing at once in a Claude Managed Agents multiagent session. My plan is a single session stream that I split up by agent. Will that work?*

Not for previews. With event deltas (the beta feature for rendering text while the model generates it), a connection previews only the thread it is reading. The session-level stream previews the primary thread, and previews from child threads are never cross-posted to it.

For each subagent you want to watch, open that subagent's own thread stream at `GET /v1/sessions/{session_id}/threads/{thread_id}/stream` and opt in there with `event_deltas[]`. Listing threads with `GET /v1/sessions/{session_id}/threads` shows you which ones exist. Only assistant text is previewed, never tool use, tool results or MCP results.